**Listed a Bedrock ARN in Claude Desktop with a nice label. How do I get `maxEffort` and `defaultModelEffort` to apply to it?**

Set `behavesAs` to the Claude model behind the ARN. In Claude Desktop on 3P with Amazon Bedrock, `inferenceModels` can include application-inference-profile ARNs and provisioned-throughput ARNs, and for such an entry `behavesAs` tells the app which Claude model it represents. Once it is set, `maxEffort` and `defaultModelEffort` apply to the model.

There is a second effect to know about: sessions on the ARN then also assume that model's context window. The `labelOverride` you already added does a separate job, showing a readable name in the model picker in place of the raw ARN.